Set `mcp_server_url` on an `anthropic_beta_vault_credential` by copying the URL from the agent's `mcp_servers` entry. In the Anthropic Terraform provider (beta), this argument ties a vault credential to the MCP server that it's meant for. The API matches a credential to an agent's MCP server by URL alone, so the two places must hold the same URL.